The `Large workflow` warning in Claude Code, shown when a dynamic workflow schedules more than 25 agents or projects more than 1.5 million tokens, responds to two settings. First, a size guideline that you select yourself (the agent count Claude aims for when writing a workflow) substitutes its count for the 25-agent threshold; the built-in default guideline keeps it at 25. Second, a session with ultracode on never shows the warning, since enabling ultracode already opts you in to large runs.